Tomás, a contracts manager, has an NDA to turn around by noon. He wants a list of where it departs from company standards and wording to fix each departure.

In Claude Cowork, the Commercial Legal plugin includes a skill called `/review` for this. It takes a vendor agreement, NDA or SaaS subscription, walks it against the team's playbook (its standard contract positions), flags the deviations and drafts the redlines.

The plugin is optional. If Tomás's admin manages plugins and Commercial Legal isn't available to him yet, he can skip it. With the contract and the playbook in his working folder, a plain prompt works: he asks Claude to review the agreement clause by clause against the playbook, mark each clause green, yellow or red, and draft the redline and rationale for the yellow and red ones.